**Redirects, sign-in pages, and filters in connector file transfers**

If your storage responds with a redirect, a file transfer between Claude and your connector fails. Serve or accept the file at the first address instead. Also remove anything that screens requests to that address, whether it is a bot challenge, a sign-in page, a `User-Agent` filter, or a filter on source address. The address in question is the URL that your MCP server puts in a target, which is the name that the experimental File Uploads and Downloads extension (`io.modelcontextprotocol/files`) gives to the object locating one file for upload or download.